**Gathering output without a reply each time**

Nadia likes to run several quick checks in Claude Code before asking her real question. She types `! git status`, then `! ls -la`, and Claude comments after each one. She would rather collect the output quietly and ask once.

The `!` prefix is Claude Code's shell mode, which runs commands directly. Claude responds to the output automatically once it lands in the transcript, which is why `! npm test` yields an explanation of the failures without a second prompt. Each of those responses costs the same as sending a normal prompt.

To add the output to context without a response, Nadia sets `respondToBashCommands` to `false` in `settings.json`:

```json
{
  "respondToBashCommands": false
}
```

The commands and their output still enter the conversation, ready for her question.